**Glossary: the types behind a Claude request in the Anthropic Rust SDK**

These entries cover names that appear when Rust code builds a message request and reads the reply. The SDK is in beta. One snippet, with imports left out, uses all of them:

```rust
let params = MessageCreateParams::builder()
    .model(Model::ClaudeOpus5_6)
    .max_tokens(1024)
    .messages([MessageParam::user("Why is the sky blue?")])
    .system("Be brief.")
    .thinking(ThinkingConfigAdaptive::new())
    .output_config(OutputConfig::new().effort(EffortLevel::High))
    .build();
let message = client.messages().create(params).await?;

for block in &message.content {
    match block {
        ContentBlock::Thinking(block) => println!("Thinking: {}", block.thinking),
        ContentBlock::Text(block) => println!("{}", block.text),
        _ => {}
    }
}
```

**`MessageCreateParams`** holds a request. Its `builder()` exposes each parameter as a method (`.model()`, `.max_tokens()`, `.messages()`, `.system()` and others), and `.build()` produces the finished value. The compiler rejects code that omits a required parameter.

**`MessageParam::user()`** makes a user message. A plain string is enough for a text question. It also takes an array of blocks, in which `ImageBlockParam` and `DocumentBlockParam` values are converted with `.into()` and placed beside `ContentBlockParam::text(...)`.

**`ThinkingConfigAdaptive`** selects adaptive thinking. A new value goes to the builder's `.thinking()` method.

**`OutputConfig` and `EffortLevel`** work together. Effort belongs to the output config, so the level is set on `OutputConfig::new()` and the result is passed to `.output_config()`.

**`ContentBlock`** is the type of each item in `message.content`. The `Thinking` variant keeps its content in a `thinking` field and the `Text` variant in a `text` field. The `_ => {}` arm skips all other variants.

**`text()`** is the shortcut on a reply when only its text matters. Any other content, thinking included, calls for the match shown above.